Suppose an agency using Claude for Government wants a separate organization for its Research Office. Creating it is only part of the job: Research Office must also receive seats drawn from its billing account's pool, assigned on Seats and confirmed with Save, and it needs a routing rule that sends people to it. The tenant administrator creates it by opening Organizations, expanding Add organization, filling in the form, choosing the billing account, and selecting Add.